**`continue_conversation` and `resume` (Python Agent SDK)**

`continue_conversation` and `resume` are the two `ClaudeAgentOptions` fields in the Claude Agent SDK for Python that pick up earlier work. `continue_conversation` is a boolean, `False` by default, and `True` continues the most recent conversation. `resume` is a `str | None`, `None` by default, and holds the ID of the session to resume. Without either one, each `query()` call starts a new conversation.

```python
from claude_agent_sdk import ClaudeAgentOptions

options = ClaudeAgentOptions(continue_conversation=True)
```